Three different places hold Anthropic's change histories, divided by product. For Claude Apps, go to the Claude Help Center. For Claude Code, read CHANGELOG.md in the `claude-code` repository. For a change to a client SDK, the Claude Console or the Claude API, the newest-first list to consult is the Claude Platform release notes.